Multimodel strategies on Claude Platform exist to reduce cost. Such a strategy combines a frontier model (a highly capable one) with a lower-cost model, and it arranges the work so that most tokens are billed at the lower rate. The frontier model still takes part in the workload, but it accounts for the smaller share of the tokens. The saving therefore comes from where the token volume lands: the majority is processed at the cheaper model's price.